**`teammateMode` values**

`teammateMode` is a Claude Code setting that accepts four values: `"auto"`, `"tmux"`, `"iterm2"` and `"in-process"`. If it is set to anything else, Claude Code shows the message `"teammateMode" must be one of "auto", "tmux", "iterm2", "in-process"`. Resolve it by changing the value to one of those four strings, as in this example:

```json
"teammateMode": "tmux"
```